# Non-essential services in Claude Desktop on 3P

Claude Desktop on third-party (3P) is Claude Desktop configured to use an inference provider such as Google Cloud's Agent Platform, Amazon Bedrock, or Microsoft Foundry. Some of its interface features depend on a group of fetches called non-essential services. The group includes the icons for connectors and websites, the sandboxed iframe that renders interactive artifact previews, and the sandboxed iframes that render MCP Apps, which are the interactive widgets that connectors can display.

One managed-configuration key controls the group. `disableNonessentialServices` defaults to `false`, and setting it to `true` blocks icon, artifact-preview, and MCP App widget fetches.

## How website icons are fetched

In version 20.10192.0 or later, each website that Claude finds in a web search or cites gets an icon. The app requests it from Google using only the site's main domain, such as `example.com`, so the page's address isn't sent. A name without a public domain, such as an intranet host, triggers no request.

If an organization is HIPAA-ready and uses the Enterprise Admin Console, the app makes none of these requests. Any other organization that handles protected health information has to set `disableNonessentialServices` to `true` to stop them.

## What users see with the key set to `true`

Connectors and websites appear with generic icons, and videos in slide decks don't play. Where an MCP App widget would have appeared, the conversation shows "There was a problem displaying content from" followed by the connector's name.

Files that Claude creates in the Claude tab remain usable. HTML files still open in the app as working pages. From version 20.3155.0, React files open as working pages too, and the app shows them without Anthropic's preview page.